Right after Claude finishes a reply, Tomasz's terminal sometimes locks up. The trouble started when he added a clever pattern that turns review IDs into clickable links in the Claude Code footer.

The likely cause is his regex in `footerLinksRegexes`, the user or managed setting behind those footer badges. When a turn completes, Claude Code matches each entry's `pattern` against the turn output on the main thread, so a slow regex blocks the UI until it finishes. Nested quantifiers such as `(a+)+$` can take exponentially long against certain inputs and freeze the session.

Tomasz should keep every `pattern` linear and avoid nesting `+` or `*`. A flat pattern like this one has no nested quantifier:

```json
{
  "footerLinksRegexes": [
    {
      "type": "regex",
      "pattern": "\\b(?<key>REV-\\d+)\\b",
      "url": "https://review.example.com/{key}",
      "label": "{key}"
    }
  ]
}
```